A first-party cache report, meaning a statement from a first-party product surface that some change keeps the prompt cache intact, carries no guarantee for Claude API customers. Those products and API customers are served through different paths, so the result does not transfer from one to the other. Such a report is best treated as an unconfirmed claim. To confirm it, a developer runs an API-side probe, making the same change through the Claude API and checking whether the cached prefix is still read or is billed again in full.